A strategy consultant has a client meeting coming up and needs hard numbers about what is happening in the market. She can phrase her questions easily in plain English, but the figures she wants sit in datasets she has no access to. While browsing the Claude marketplace she finds the Carbon Arc MCP Server, listed under the tagline "Data infrastructure for the AI economy." Carbon Arc describes the server as a data infrastructure layer that converts natural language questions into real-world signals for decision-making, and it does this by providing access to proprietary data. That matches both halves of her problem: she asks in ordinary words, and the answers draw on Carbon Arc's proprietary data. To start using it, she selects the "Add to Claude" link on the Carbon Arc listing.